S&P Global - Adaptive Retrieval, a plugin in the Claude marketplace, takes a natural language query as its input. According to its listing, the system then dynamically routes across S&P Global data sources, which range from Market Intelligence to Energy data. It generates queries and assembles cited results automatically.